An organization that wants developers working on remote machines over SSH can remove on-device Code sessions from the Claude desktop app. Those local sessions are available by default. The managed setting that takes them away is `disableDesktopLocalSessions`, which requires Claude Desktop v1.37937.0 or later. It does not restrict Claude Code in the terminal, because the CLI ignores the key.